A freelance developer named Tunde is planning a small booking app for a climbing gym and intends to host it on the Internet Computer (ICP). He wants to know how much of the job he can do while talking with Claude, and whether that includes moving members' payments.

According to its Claude marketplace listing, ICP MCP covers four kinds of work directly from a conversation. Users can discover ICP apps and their services, query app data, make authorized updates, and create and deploy new ICP apps. Building and deploying the booking app therefore falls within what the listing describes.

Two limits shape his plan. Financial transactions are unsupported, so he has to handle payments outside ICP MCP. And if he wants Claude to work with an ICP app that the gym already uses, that existing app must explicitly enable agent access first.